Jonas maintains a very large game repository and has already baked a clone of it into his runner image. He wants cloud sessions on his Claude Code self-hosted runner to work from that copy, without writing a `checkout` hook, the lifecycle script that can prepare a session's repository.

The `--repository-folder <owner>/<repo>=<folder>` flag covers this case. At `--capacity 1`, the runner uses `<folder>` as the clone of a repository that no `checkout` hook prepares, which reuses the pre-warmed checkout.

```bash
--capacity 1 --repository-folder acme/engine=/workspace/engine
```

For a second repository, Jonas repeats the flag. If he configures the runner through its environment instead, `SELF_HOSTED_RUNNER_REPOSITORY_FOLDER` takes the entries separated by commas. Nothing is set by default. The flag requires Claude Code v2.1.328 or later, and self-hosted environments are in public beta on Team and Enterprise plans.